Running Claude on AWS doesn't settle which beta header a cheaper post-refusal retry needs, because the AWS offerings differ. On Amazon Bedrock (bedrock-runtime) and Amazon Bedrock, the choice is between `fallback-credit-2026-06-01` and `fallback-credit-2026-07-01`. On Claude Platform on AWS, either of those works, and so does `server-side-fallback-2026-06-01` or `server-side-fallback-2026-07-01`. A team that uses more than one of these offerings can pick a `fallback-credit` header to cover them all for the Messages API beta known as fallback credit.